Bringing an organization's own key to Claude Platform doesn't change how profile fields are encrypted, because Anthropic's key still covers them. Customer-managed encryption keys (CMEK) reach neither `name` nor `metadata` on a user profile. Anthropic also says to keep sensitive personal data out of one field in particular, the profile's `metadata`.